An animation studio's pipeline lead, Sunil, wants artists' scripting sessions to open on the render server, on its unusual port and in the tools folder, without anyone typing details.

He writes an entry in `sshConfigs`, the managed list of SSH connections in Claude Desktop on 3P (third-party):

```json
{
  "sshConfigs": [
    {
      "id": "render-1",
      "name": "Render server",
      "sshHost": "render1.corp.example.com",
      "sshPort": 2222,
      "startDirectory": "/srv/tools"
    }
  ]
}
```

Three attributes are required. `id` is his own choice, unique in the list, and a user's entry with the same ID in Claude Code's user settings replaces his. `name` appears in Code's environment menu. `sshHost` is a host, user@host, or a host alias from the user's `~/.ssh/config`.

Optional are `sshPort` (integer, 1 to 65535), `sshIdentityFile` (path of a private key file on the user's device) and `startDirectory` (the host folder where sessions start, beginning with `/` or `~/`). The host must also pass `sshHostAllowlist`.